Two colleagues share one script that shows how much of their usage allowance is spent. It works for Dana, yet Ravi's bar stays blank. The script runs in the Claude Code status line, which passes session JSON on stdin, and it reads the `rate_limits` object.

That object isn't sent to everyone. It appears only for claude.ai Pro, Max and Ultra subscribers, or behind a Claude apps gateway that sets a spend limit for the user. Dana has a Max subscription. Ravi meets neither condition, so his JSON has no `rate_limits` key.

Dana also sees a blank for a while, because even for eligible users the object arrives only after the session's first API response. The shared script should therefore accept absence as normal:

```bash
jq -r '.rate_limits.seven_day.used_percentage // empty'
```